**End of a hold: result, user message or time limit**

A hold on a `wait` call (async tools, Claude Messages API) is the period in which the application leaves that call unanswered. It ends at the first of three events: a running call has a result to send, the user sends a message, or the time limit passes. The limit is the smaller of `timeout_seconds`, from the call's input, and `max_wait_seconds`, from the wait tool's entry in `tools`. If neither is set, no limit exists, so consider adding one in the application.